BMS is one of the companies quoted on Anthropic's Claude for Life Science Teams page. In its testimonial it called AI "the single most powerful opportunity BMS has to accelerate our mission for patients." The company credited Claude with giving it three things: agentic capabilities, pace of innovation and security. BMS said these let it unlock decades of siloed knowledge for every employee and operate in a fundamentally different way in the next decade of biopharma.